Having the Admin role is not sufficient by itself to flip the Claude Console's **Compliance API** toggle for a Claude Platform on AWS organization. An IAM permission is needed too, and it is the same one needed when you call Update Compliance Settings with AWS credentials. Setup finishes with enablement, since no Compliance Access Key or Admin API key is created. The permission to grant your IAM principal is `UpdateComplianceSettings` on `Resource: "*"`.